**Stripped entries in managed `sandbox.credentials`**

In Claude Code, `sandbox.credentials` lists the credential files and environment variables to protect from sandboxed commands. When the key comes from managed settings, which an organization deploys, Claude Code strips any entry whose `mode` is unknown or whose `path` or `name` is invalid. Other validation failures can instead degrade an entry to `deny`. Both outcomes produce a warning, and neither affects the remaining valid entries, which Claude Code still enforces.